**`events/poll` request parameters (MCP Events, SEP-3415)**

In the MCP Events extension as accepted in SEP-3415 (Final, created 2026-10-05), `events/poll` takes `name` (the event type), `arguments` (the subscription arguments) and `cursor` (the position to resume from, where `null` means start from now). Two parameters are optional. `maxAgeMs` tells the server not to replay events older than that many milliseconds, and `maxEvents` caps the number of events returned.

```json
{
  "name": "email.received",
  "arguments": {"from": "*@anthropic.com", "redact_pii": true},
  "cursor": null,
  "maxAgeMs": 300000,
  "maxEvents": 50
}
```